**The EasyPost plugin for Claude: an overview**

EasyPost is a plugin in the Claude marketplace that links a user's EasyPost account to Claude, so that shipping can be managed from a conversation. Its tagline is "Make smarter shipping decisions, instantly."

Once the account is connected, the plugin supports six kinds of request that its listing names. A user can ask Claude to get shipping rates, buy labels, check delivery status, confirm live carriers, add insurance coverage, or check a claim. Four of these retrieve information, and two of them, buying a label and adding insurance, are purchases.

The marketplace listing describes the information side as bringing "shipping intelligence into Claude." In practical terms, the listing says that users can see three things without leaving the conversation: where their packages are, what they paid, and how their account is set up. It also calls the plugin the fastest way to get a clear read on a shipping operation before the next move, which is the listing's own claim.

The purchasing side carries a cost. When a user buys a label or adds insurance through the plugin, the charge goes to the payment method on that user's EasyPost account. According to the listing, Claude first shows the carrier, the service, and the price, and asks the user to confirm.